**Connector sign-in lands on `/authorize` at the MCP server's host**

While someone connects an MCP server to Claude as a connector, the browser may open `/authorize` on the MCP server's own hostname, where no sign-in page exists, and the flow stops. This symptom means Claude assumed that the origin of the MCP (Model Context Protocol) server is also the OAuth authorization server. Claude makes that assumption as a fallback when it is unable to read the server's protected resource metadata, the document specified by RFC 9728.